An organization that reviews messages flagged by Anthropic gives one overall answer for the compliance review case: the messages violated a policy (`"violation"`) or they violated none (`"no_violation"`). It can also send per-message conclusions in `verdicts`, but Anthropic makes no check that the overall answer agrees with them. In a request to `POST /v1/compliance/review/cases/{case_id}/respond`, the beta Respond to Review Case endpoint of the Claude API, the overall answer goes in the top-level body parameter `determination`.

```json
{
  "determination": "violation",
  "policy_categories": ["fraud"]
}
```